**Code review: the Cancel button in an MCP client**

A client built for Model Context Protocol (MCP) version 2026-07-28 sent a request with the ID `"123"` and gave it the progress token `"oivaizmir"`. The pull request sends this message when the user presses Cancel:

```json
{
  "jsonrpc": "2.0",
  "method": "notifications/cancelled",
  "params": {
    "requestId": "oivaizmir"
  }
}
```

**Blocking: wrong identifier.** `requestId` names the request to cancel, and it MUST match the ID of a request that the client issued earlier. The value here is the progress token. That token, supplied in the initial request, serves a different purpose: it appears as `progressToken` in `notifications/progress` messages and links each update to the request in progress. Send `"123"` instead.

**Suggestion: say why.** `CancelledNotificationParams` accepts an optional `reason` string that explains the cancellation. The value MAY be logged or shown to the user, so write it as readable text.

**No change needed: `_meta`.** The params object has three fields. `requestId` (type `RequestId`) is the only required one, while `reason` and `_meta` (a `NotificationMetaObject`) can be left out.

The corrected params are:

```json
{
  "requestId": "123",
  "reason": "User requested cancellation"
}
```

**Note on timing.** The request SHOULD still be in flight when the client cancels, but latency means the notification MAY arrive after the request has finished. The notification signals that the result will go unused, so associated processing SHOULD stop.